**How big can a tool result be when my server runs as a connector in claude.ai?**

I'm building a remote MCP (Model Context Protocol) server, and one tool can return a very long list of records. Where's the ceiling?

**Answer:** In claude.ai and Claude Desktop, a single tool result from an MCP server used as a connector can be at most about 150,000 characters. The figure is approximate, and it is measured in characters. Claude Code has a separate limit measured in tokens: 25,000 tokens, configurable with `MAX_MCP_OUTPUT_TOKENS`. If people will reach your server from both places, design the record-listing tool so that its output fits each limit.